**How much warning was there before Claude Sonnet 4 and Sonnet 4.5 lost their million-token window?**

About a month. On March 13, 2026, the 1M token context window was still in beta for Claude Sonnet 4.5 and Claude Sonnet 4. On March 30, 2026, Anthropic announced that the beta would end for those two models on April 30, 2026. The notice said that afterward the `context-1m-2025-08-07` beta header would have no effect on them, and that requests exceeding the standard 200k-token context window would return an error. The retirement happened on April 30 as scheduled. The migration path was Claude Sonnet 4.6 or Claude Opus 4.6, which supported the full 1M window at standard pricing with no beta header.